**Q: What makes a good interface for MCP prompts? I have the server connection working but no idea what the UI should cover.**

A prompt in the Model Context Protocol (MCP) is a template from a server that the user invokes explicitly. The protocol leaves the design to you, but it names four key principles for the interface:

- **Discovery:** users can easily find which prompts are available.
- **Descriptions:** each prompt states clearly what it does.
- **Argument input:** filling in arguments feels natural, and the input is validated.
- **Transparency:** the prompt's underlying template is shown to the user.

For a "Plan a vacation" prompt, that means the user can find it, read that it guides vacation planning, enter values such as origin and destination with checks, and see the template behind it.